A pet-food brand's social media coordinator has a finished spoken ad and wants captions that follow the words, for people watching with the sound off. The QuickDesign CLI, which Claude drives through the QuickDesign skill in the claude-plugins-community repository, adds karaoke-style captions as a step after generation.

```bash
quickdesign video subtitle ./final.mp4 \
  --style tiktok --language en \
  -o ./final-subbed.mp4 --wait
```

The command takes `./final.mp4`, applies the `tiktok` style for English speech, and writes the captioned version to `./final-subbed.mp4`. These captions come from real ASR, automatic speech recognition, rather than being burned in by the video model. The skill's generation prompts match this by including "No subtitles or on-screen text.", leaving captions for this later step. Further guidance sits in `references/auto-subtitle.md`.